**Q: Claude Models on Google Cloud (Anthropic managed) here. Trusted organizations list for sandboxes: available or not?**

Not available. In Claude Managed Agents (beta), the trusted organizations list normally lets another organization's API keys and access tokens work in your sandboxes. You can't use it when any one of these describes the session's organization (the organization that runs the session):

- HIPAA readiness is turned on.
- It is on Claude Platform on AWS.
- It is on Claude Models on Google Cloud (Anthropic managed).
- It belongs to a K-12 school or district.

Your setup matches the third condition, so move the Claude API calls that use other organizations' credentials out of the `limited` sandbox. Depending on the call, that can mean a custom tool that your application runs, or your own machine, CI or servers.